Omar manages a library system and wants to know how many days each book stayed out on loan. He has written such queries in MySQL for years, but the loan records now sit in Snowflake.

Argument order is what changes. The SQL dialect reference in the data-context-extractor skill (data plugin, Anthropic's knowledge-work-plugins repository) writes the difference in days this way:

```sql
-- BigQuery
DATE_DIFF(end_date, start_date, DAY)
-- Snowflake
DATEDIFF(DAY, start_date, end_date)
-- PostgreSQL/Redshift
DATE_PART('day', end_date - start_date)
-- Databricks/Spark SQL and MySQL
DATEDIFF(end_date, start_date)
```

Snowflake takes the unit first and then the start date before the end date. MySQL and Databricks use the same function name but put the end date first and take no unit. BigQuery spells it with an underscore and puts the unit last. Omar must add `DAY` and reverse his two dates.